Structured outputs on the Claude API take a schema written in standard JSON Schema, with some limitations on which features the schema may use. The same limitations cover two uses: JSON outputs, and strict tool use, which means a tool defined with `strict: true`. Both run through one grammar pipeline. A developer who learns the schema rules for JSON outputs therefore also knows them for strict tools. Some of the rules and limits differ on Claude 5.5 and earlier models.